**`enable_file_checkpointing` and `rewind_files()`**

`enable_file_checkpointing` is an option in `ClaudeAgentOptions`, and `rewind_files(user_message_id)` is a method on both `ClaudeSDKClient` and `Query`. Version 0.1.15 of the Python Claude Agent SDK added the pair to provide file checkpointing, which reverts file changes made during a session back to a specific checkpoint. The feature is useful for exploring different approaches or for recovering from unwanted modifications.

```python
options = ClaudeAgentOptions(enable_file_checkpointing=True)
```